Someone who wants Claude to manage tabs in Brave Browser, move between pages, read what a page contains or automate the browser can find an extension for those jobs in the Claude marketplace on claude.com. Its listing sums up the purpose in one line, "Control Brave Browser tabs, windows, and navigation", and the extension's name is Brave (AppleScript).